A Claude Tag Bundle carries a single instruction text alongside its access, which can include connectors, repositories, plugins, credentials, and domains. Every Slack channel and workspace where the Bundle is attached shares that text. Channels and workspaces have their own instructions too, and those are separate from the Bundle's; to give instructions to just one channel or workspace, change Claude Tag settings instead. The Claude Tag API, which can change Bundle instructions, is in beta and available only to Claude Enterprise organizations.